**We poll the Compliance API every 30 seconds for `anthropic_access` events so we can react live. Does faster polling help?**

Polling speed won't turn this into a live signal. Access Transparency delivers `anthropic_access` events (human views of covered content by Anthropic personnel) and `cmek_preserve` events (content preserved beyond the standard retention window) to your Compliance API feed within 2 business days of the access or preservation they record.

For that reason the feed should not be treated as a real-time alerting channel. An event your poller picks up now may describe something that happened up to 2 business days earlier, and its `accessed_at` timestamp tells you when.